# `UserPromptSubmit` hooks and Code Mode output

`UserPromptSubmit` hooks don't receive code output from Code Mode on Claude Code v2.1.328 or later. Code Mode is the experimental, off-by-default feature in which Claude writes JavaScript that makes several tool calls in one step. The restriction holds even for a `UserPromptSubmit` hook that an administrator sets in managed settings. If such a hook currently inspects what Claude's code returns, move that check into a `PostToolUse` hook that matches `REPL`, the tool that runs the code.